The write-spec skill in Anthropic's product-management plugin, which turns a feature idea or problem statement into a spec or PRD (product requirements document), warns against ambiguous words in acceptance criteria. It names three examples: "fast", "user-friendly" and "intuitive". In place of such words, the skill says to define concretely what they mean for the feature being specified.